# Timeline of a `/ramp` Onboarding Session

The `/ramp` skill onboards new students in the legal-clinic plugin, which Anthropic publishes for law school clinics in its claude-for-legal repository. The opening message estimates about twenty minutes, and the student can pause anytime.

**Part 1, 5 minutes: this clinic.** The skill covers practice areas, clients, jurisdiction, case management and supervision. This is orientation to the practice areas only. Substantive law is not taught, because the skill is not a doctrinal course.

**Part 2, 5 minutes: the commands.** Each command the student will use is explained, along with what to verify before relying on it.

**Part 3, 8-10 minutes: practice exercises.** A fake client supplies material for an intake, a draft and a research roadmap.

**Part 4, 2 minutes: verification habits.** This segment runs through reading outputs as starting points, verifying citations, checking details specific to the jurisdiction, responding to uncertainty flags, and a reminder of how supervision works.

**Closing.** The skill sums up: "You've run an intake, drafted a document, and built a research roadmap." It tells the student that a first real case will feel much the same, with two differences: a real client, and a professor reading the work. Its final line directs the student to `/ramp --card`.

**The card.** That command generates a printable one-page reference intended for handing out on day one. It holds the condensed commands table, what Claude can and can't help with, the verification habits, and the professor's name from the clinic's CLAUDE.md configuration file as the person to ask when stuck.

**After the session.** No certification of readiness follows. The professor determines when the student takes a real case.